Finding out that a scheduled Claude Managed Agents run has failed does not require a loop that repeatedly checks its status. The same goes for noticing a paused deployment or the publication of a new agent version. Each of these can reach an application as a webhook event, because on June 30, 2026 webhook coverage was extended to the lifecycle of agents, deployments, and deployment runs.